**Why would `claude-opus-5-6` look for a file in the sandbox when my custom REPL wrote it on my server? Aren't they the same machine?**

They are different machines. Offering the Claude API's code execution tool next to a client-provided tool that also runs code, such as a custom REPL or a Bash tool, creates a multicomputer environment. The code execution tool runs in Anthropic's sandboxed container. Your REPL runs in a separate environment that you control, so a file it writes isn't in the container.

In this setup, a model that supports code execution, such as `claude-opus-5-6`, can sometimes call the wrong tool or act as if the two environments share state. System prompt instructions that spell out the separation are the recommended fix.